**QA filed a bug: "status line lags a few seconds behind the tool result when streaming." Real bug or expected?**

Expected. When you stream a response from the Claude Messages API with a supported model such as Claude Sonnet 5.5, several seconds can pass before a progress update arrives, and that pause is normal. A progress update is the short note that Claude writes between tool calls about what it found and what it does next. It comes back as its own thinking block, right before the tool call that it introduces.

A gap of that size doesn't suggest that `thinking.display: "updates"` or the `thinking-display-updates-2026-08-18` beta is set up wrong. Also tell QA that Claude Sonnet 5.5 can skip an update entirely, so some steps may have no status line.